A trust-and-safety coordinator at an education company tracks review cases in a shared spreadsheet, typing in by hand when each was answered and what the company concluded. The sheet and reality have drifted apart.

The Compliance API's activity feed provides the record. When a customer's response closes a review case through the Compliance API, a `compliance_review_case_responded` activity is logged:

```
GET /v1/compliance/activities?activity_types[]=compliance_review_case_responded
```

`case_id` identifies the case that the response closed and begins with the prefix `rvc_`. `determination` is the customer's conclusion on the case as a whole, with the values "no_violation", "violation" or "unspecified". It is optional and is null when the response has no determination, so a closed case does not always come with a verdict. The coordinator can fill the spreadsheet from these records, leaving the conclusion column empty for null and never assuming "no_violation".